**Does my JSON output schema share an optional-field budget with my strict tools?**

*Setup: Claude Fable 5.1, three strict tools with six optional fields each, plus a response schema with eight optional fields.*

It does, and you're over. On Claude 5.5 and earlier models, which include Fable 5.1, structured outputs allows 24 optional parameters per request. The count spans strict tool schemas (tools with `strict: true`) and JSON output schemas together, and any parameter missing from `required` is optional.

Your tools contribute 18 and the output schema adds 8, for 26 in total. Moving at least two parameters into `required` gets you to 24. The budget fills faster than it seems: four strict tools with six optional parameters each use all 24, although none of them looks complex alone.